# Design Note: Section Splitting for a Markdown Knowledge Base

**Context.** The team is building a RAG (Retrieval Augmented Generation) pipeline that retrieves chunks, meaning pieces of documents, and adds them to prompts for Claude on Google Cloud's Vertex AI. Every article in the knowledge base is a markdown file with `## ` section headers.

**Goal.** Chunks must stay semantically coherent and give meaningful context when retrieved.

**Decision.** Use structure-based chunking, which follows the natural organization of a document: headers in markdown, or paragraphs and other structural elements in other formats. The approach works very well when structure is guaranteed, as it is here. The Python implementation splits on section headers with a regular expression:

```python
import re

def chunk_by_section(document_text):
    pattern = r'\n## '
    return re.split(pattern, document_text)
```

**Alternative considered.** Semantic-based chunking, the most sophisticated option, analyzes meaning and relationships between sentences. A typical version breaks the text into sentences, applies NLP techniques to measure semantic similarity, and groups related sentences into coherent chunks. It can deliver the highest quality chunks. The team set it aside because it is computationally expensive and more complex to implement, and because simpler approaches work well enough for most applications.

**Known risk.** The decision rests on consistent structure, which many documents lack. Plain text files, PDFs or user-uploaded documents might offer no clear markers to split on, so adding any of them to the knowledge base requires revisiting this choice.